**Q: I'd like a reviewer of my own design in Claude Code, sitting next to the built-in one. What do I build it with?**

There are two ways: write a reviewer subagent, or write a review skill. A subagent works in its own context window, which is how the built-in `/code-review` runs in a terminal session without filling your conversation. A skill is a set of instructions for Claude, and `/code-review` is itself a bundled one.

Watch the name if you choose a skill. A project or personal skill called `code-review` replaces the built-in `/code-review` command, so pick a different name to keep both. When your only goal is to give the existing review project rules, a `REVIEW.md` file is the place to add them.